When MCP servers or gateways start refusing tokens from self-hosted Claude Managed Agents servers, one possible cause is that someone reran key creation and the public key export, overwriting the key and publishing a different one. The key in question is a 2048-bit RSA key in a directory with mode 700, made from the extracted archive's top level with `mkdir -m 700 agent-identity` followed by:

```bash
openssl genpkey -algorithm RSA -pkeyopt rsa_keygen_bits:2048 -out agent-identity/signing-key.pem
```

That file is the agent identity signing key.